**I've managed inventory for years and think in pieces and case counts. Why does the restock skill in Anthropic's Small Business plugin insist on putting dollar amounts next to everything?**

It is one of the skill's explicit rules. The restock skill tells Claude not to report units without dollars, and its stated reason is that "The owner is deciding about cash, not pieces."

Unit quantities still appear, since the rule only forbids showing them alone. A proposed reorder is meant to show what the quantity costs as well as how many pieces it covers, so the business owner can judge the purchase as a spending decision before approving it.